Bundles with an unsupported attachment, such as one to a project or to an Enterprise Grid as a whole, accept a single content change through the Claude Tag API (beta, Claude Enterprise organizations only): deleting credentials. A Bundle's contents are its instructions, repositories, plugins, credentials, and domain entries. Any other change to them returns `400` with `bundle_attachment_not_supported`, and deleting a domain entry counts as such a change.